**Q: OSS Scanner: free, or is there a bill? And which models run it?**

Projects that join OSS Scanner pay nothing. Anthropic's service, announced as available on Oct 8, 2026, scans eligible open-source projects at no cost. The work is done by what Anthropic calls its strongest models, and it names Claude Mythos as one of them. Anthropic describes the scanning of enrolled projects as regular and in depth. Two conditions apply: the service is opt-in, so a project has to join, and it covers only projects that are eligible, which Anthropic's announcement says is decided case by case.